**Q: I've been reading about the nonprofit lender Pacific Community Ventures and its AI voice surveys. Does their leadership say Claude does the whole analysis, or are people still responsible for part of it?**

People remain responsible for the judgment and the communication. Bulbul Gupta, CEO and President of Pacific Community Ventures (PCV), credited the model with a large time saving in Anthropic's case study: "Claude has brought the analysis time down massively." She followed that with a limit: "It's still on our team to monitor, evaluate, and assess the insights, and communicate the 'so what' to external stakeholders." In her account, the analysis goes faster with Claude, while PCV's staff still oversee the results, weigh the insights and explain what they mean to people outside the organization. PCV's survey tool, AIKKA, runs on Claude Opus through the API.